Action items captured from meetings can be created, updated and searched by Claude so that follow-ups stay tracked. Four tools deal with tasks: `add_task`, `update_task`, `search_tasks` and `get_task`. Only `search_tasks` uses the plural form in its name. These tools are part of the Wispr Flow integration, which is listed in the Claude marketplace.